**Q: I saw the October 20, 2026 Claude for Financial Advisors webinar on the calendar. I assume that's the product's launch event, right?**

No, the launch webinar came earlier, and the October 20, 2026 session was planned as its follow-up. After that launch webinar, Anthropic gathered the security and compliance questions it had heard most often from wealth management firms. The announced format had two parts: Dor Fledel, billed as Product at Anthropic, would first work through the compiled questions one by one, and would then take questions live from attendees. Its full title was "Claude for Financial Advisors: Your Cowork Security and Compliance Questions, Answered."